**Refusal versus interruption: how a project delete can fail**

Delete project is the Compliance API endpoint that removes a claude.ai project for a Claude Enterprise organization. It needs a Compliance Access Key with the `delete:compliance_user_data` scope. For a project in the new projects experience, it deletes the project together with its remote sessions, its attachments and the memory that Claude keeps for it. That work is not always finished in one call, and a failed call can leave the project in two different states.

*Refusal.* When the project has a session that blocks the delete, the endpoint answers 409 Conflict and removes nothing. The session of a thread connected to the owner's computer is one such blocker, and it is an example rather than the only case. Size can have the same effect: a project holding more than 5,000 sessions can be turned away with the same 409. The wording is "can be", so a project above that count is at risk of refusal rather than certain to be refused.

*Interruption.* A 429, or a 503 that carries no error code, can arrive when the work is already under way. Some sessions may be gone by then, and the error does not bring them back. A project with many sessions can therefore shrink over several calls before one of them returns 200.

The practical difference concerns exports. After a 409 caused by a blocking session, that call took nothing away. After a 429 or a 503 with no error code, sessions may already be missing. Anything worth keeping, such as sessions, attachments and the owner's chats, is exported before the first call is sent.